**A lost cache in the middle of an effort test**

A developer runs the first half of a Claude API conversation at one effort level, switches for the second half, and compares what each half cost. The numbers mislead, because the switch invalidated the prompt cache and that loss is mixed into the comparison. The trigger is a mid-session change to top-level effort, the `output_config.effort` value on the request. Giving every level a session of its own keeps the distortion out of the test.